**Tightening `allowedWorkspaceFolders` from a bootstrap server**

`allowedWorkspaceFolders` has three kinds of change that start to apply before the restart in Claude Desktop 20.12914.0 or later, when they come from a bootstrap server, the organization's endpoint for per-user configuration. They are removing a folder, making a folder read-only, and setting the key for the first time. Each can interrupt running sessions. The app still asks for the restart, because running work can keep its access to folders until then.